The owner of a small bakery wonders why some of her bills get filed without a word while others come back to her with a question. The ap-processor skill in Anthropic's small-business plugin draws that line with a confidence threshold. Claude codes a bill automatically, meaning it assigns the account without asking, only when two conditions hold: the vendor's history agrees across at least three prior bills, and nothing on the current bill contradicts it. Her flour supplier, with many matching past bills, would qualify. A vendor with only two prior bills would not, and neither would a familiar vendor whose new bill conflicts with the pattern. Those bills go on a "needs your call" list, each with a proposed code and one line of reasoning for her to decide on.